**Q: How is code in the Anthropic Python SDK supposed to react when it meets a value it has never seen before?**

It depends on what the value is used for. CLAUDE.md, the contributor guide in `anthropics/anthropic-sdk-python`, lists "failing open on unknown values" as a common mistake. Failing open means allowing something because the code didn't recognize it. A permission or security decision must do the opposite and treat an unrecognized value as a denial.

Data is handled differently. Accumulators, the code that folds incoming events into a result, match the event types they know and return everything else unchanged. The guide names `lib/sessions/_accumulate.py` as code that works this way.